**My validation result has `"http_response": null` under `refresh` but a full 401 under `mcp_probe`. How do I read those two blocks?**

They describe separate things. Claude Managed Agents (beta) returns a `vault_credential_validation` object from `mcp_oauth_validate`. Its `mcp_probe` field covers the MCP handshake step that failed: a `method` such as `initialize`, plus an `http_response` with `status_code`, `content_type`, `body` and `body_truncated`. Its `refresh` field covers the attempted token refresh, as a `status` and an `http_response`. This excerpt shows a credential that has no refresh token:

```json
{
  "has_refresh_token": false,
  "status": "invalid",
  "mcp_probe": {
    "method": "initialize",
    "http_response": {
      "status_code": 401,
      "content_type": "application/json",
      "body": "{\"error\":\"invalid_token\"}",
      "body_truncated": false
    }
  },
  "refresh": {
    "status": "no_refresh_token",
    "http_response": null
  }
}
```

Here the `initialize` step drew a 401, and `refresh` shows `no_refresh_token` with a null `http_response`. Let your code accept null in that field.